**Decision guide: matching a Claude Code hook problem to its checks**

The hook-development skill of the plugin-dev toolkit (anthropics/claude-plugins-official) has a README for its utility scripts that lists four common issues with hooks. Pick the case that fits and work through its checks.

**If the hook never executes,** look at three things. The script needs a shebang, the first line that names its interpreter (`#!/bin/bash`). It must be executable, which `chmod +x` arranges. Its path in the `hooks.json` configuration file must be correct, and the README says to use `${CLAUDE_PLUGIN_ROOT}` for it.

**If the hook times out,** the README offers three suggestions: reduce the timeout in `hooks.json`, optimize the performance of the hook script, and take out long-running operations.

**If the hook fails silently,** begin with its exit codes, which should be 0 or 2. Next confirm that error messages are sent to stderr, the standard error stream, using `>&2`. Finally, validate the structure of the JSON that the hook outputs.

**If the concern is injection vulnerabilities,** four measures apply. Variables should always be quoted, in the form `"$variable"`. The script should use `set -euo pipefail`. Every input field should be validated. The toolkit's linter, `hook-linter.sh`, should be run to catch issues.

The cases point to different files. For the first two, some checks are in the script and others are in `hooks.json`, namely the path in one case and the timeout in the other. The checks for silent failure and for injection concern the hook script and what it outputs.